Connecting Datadog to Claude Tag involves more than the connector itself, since Claude also has to know how to call Datadog's API. That knowledge comes from pairing the connector with a plugin. During setup, the connect form may show a box for including it, and that box should stay selected. Otherwise an admin opens the Skills and plugins tab in Claude Tag's admin settings and adds it there. The plugin in question is the Datadog plugin in Anthropic's plugin marketplace.